**Briefing: late stages of a Binder Gauntlet run on a cluster**

*Subject.* Binder Gauntlet, from Anthropic's `anthropics/life-sciences` GitHub repository, designs and checks de novo miniprotein binders against one target domain. On a cluster (Route B in its step catalogue) each GPU step is one batch job, and CPU steps run wherever Claude Code runs.

*What needs no GPU job.* In step 5, the `binder-gauntlet` skill's cheap checks examine `designs.csv` in every selection round. They cover sequence composition, liabilities, similarity to the target and its known partners, and the like. Since they run where Claude Code runs, their GPU cost is zero.

*How many jobs to submit.* The catalogue treats steps as independent on a cluster, as it does on a multi-GPU machine. Different batches, or different predictors over one batch, can be started in the background together, as far as the GPU count or the quota permits. Any job past that point queues as `Pending`, and its deadline keeps ticking while it waits.

*What to hold back.* One structure predictor has to stay out of steps 3–5, which are re-prediction, scoring and the in-loop checks. Step 6 uses this held-out predictor on the roughly thirty selected designs, supplied as a single FASTA file, and gives it more seeds than the screen had. Output goes to `predictions/final/`, relative to the working folder, which is `/work` inside a cluster job. Step 4 (scoring, pose agreement and clustering) then runs once more on that folder.

*What the report shows.* Section 9 of the Binder Gauntlet guide asks for the held-out predictor's numbers to appear next to the screening numbers. Where the two disagree, the report states the disagreement.